A successful response did not prove that Claude Sonnet 5.5 saw every thinking block in a request. Take account B, which is not linked to account A, sending a block that Claude Sonnet 5.5 produced for A. Under the rule announced on September 28, 2026, the API removed that block before it reached the model and completed the request. Blocks from earlier models were exempt from this rule, which kept Claude Sonnet 5.5 thinking blocks with the producing account and its linked accounts.